# Utilization Targets by Role: A Comparison from the capacity-plan Skill

Utilization is the percentage of a person's working capacity that is allocated. The capacity-plan skill in the Operations plugin of Anthropic's knowledge-work-plugins repository sets a different target range for each of three role types.

| Role type | Target utilization | Reason the skill gives |
|---|---|---|
| IC (individual contributor) / Specialist | 75-80% | Leave room for reactive work and growth |
| Manager | 60-70% | Management overhead, meetings, 1:1s |
| On-call / Support | 50-60% | Interrupt-driven work is unpredictable |

Specialists carry the highest target, and even theirs stops at 80%. Managers sit lower because meetings, one-on-one conversations and the overhead of managing take part of their week. On-call and support staff have the lowest range, since interruptions cannot be scheduled in advance.

Four common pitfalls, as the skill lists them, help explain why no range reaches full capacity. The first is planning to 100% utilization, which leaves no buffer for surprises. The second is ignoring meeting load and the cost of context switching. The third is failing to account for vacation, holidays and sick time. The fourth is treating all hours as equal, when creative work and admin work differ.

The skill's general tips point the same way. It advises aiming for 80% utilization as a buffer, counting all work (BAU or business-as-usual tasks, projects, support and meetings) because nobody is fully available for projects, and reviewing the plan every month because such plans become outdated quickly.